Fatima coordinates an incident at a grocery delivery company. One colleague reports that the queue graph "looks fine", and another says this morning's config change is the cause. She wants to know whether either statement describes the present moment.

The `incident-investigate` checklist in Anthropic's claude-tag-oncall plugin has an item for each. For the graph, read the newest data point's timestamp first, and treat a stalled feed as a finding, never as "looks fine". For the blamed change, confirm that the symptom is still present before naming that change as the live cause.

Both items are short forms. The checklist points to the skill itself, under "Digging deeper", for the full rules, which are titled "Confirm evidence is current before citing it" and "A blame verdict names what started it, not what is happening now".